**How to set Project instructions in a Claude Code settings file**

**Project instructions** is the Claude Code setting that chooses between `CLAUDE.md` and `AGENTS.md` as Claude's instruction files. You can change it interactively by typing `/config` in a terminal session, or write it into a settings file as shown here. Reading `AGENTS.md` directly needs v2.1.277 or later.

**1. Pick the value.** The options are `claude-md-or-agents-md` (the default, which uses `AGENTS.md` only when no `CLAUDE.md` or `CLAUDE.local.md` is in the working directory or above it), `claude-md-and-agents-md`, `claude-md` (`CLAUDE.md` files only), and `managed-only`.

**2. Pick a file that Claude Code honors.** Use `~/.claude/settings.json`, a file passed with `--settings`, or managed settings. An entry in project or local settings files is ignored, so committing it to a repository's settings does nothing.

**3. Add the entry.** A built-in plugin reads `AGENTS.md`, so the value goes under `pluginConfigs`, keyed by that plugin's ID. This one has Claude read both kinds of file:

```json
{
  "pluginConfigs": {
    "cc-plugin-agents-md@builtin": {
      "options": { "instructionFiles": "claude-md-and-agents-md" }
    }
  }
}
```

**4. Check which versions read the file.** Before v2.1.285 the plugin's ID was `agents-md@builtin`, and those versions ignored an entry under `cc-plugin-agents-md@builtin`. If an earlier version also reads this settings file, use `agents-md@builtin` as the key. Claude Code v2.1.285 and later accepts an entry under either ID.

**5. Keep working.** The new value applies from the next message you send and in all new sessions.